**400 after upgrading to Fable 5.2 with a 5.1 advisor**

*Bumped the request model to `claude-fable-5-2`. Advisor still `claude-mythos-5-1`. Now 400. Why?*

Your advisor needs upgrading too. In the Claude API advisor tool (beta), the executor is the request's top-level `model` and the advisor is the `model` in the tool definition. `claude-fable-5-2` and `claude-mythos-5-2` executors accept only two advisors: `claude-mythos-5-2` or `claude-fable-5-2`. Every other choice returns a 400, and that includes the previous versions `claude-fable-5-1` and `claude-mythos-5-1`.

Either 5.2 model can advise either 5.2 executor, so this definition resolves the pairing error:

```json
{
  "type": "advisor_20260301",
  "name": "advisor",
  "model": "claude-mythos-5-2"
}
```